**Keeping Claude Code skills in subdirectories**

Skills stored deeper in a directory tree started to be picked up automatically on January 13, 2026, with Claude Code 2.1.6. The condition was that the work involved files in subdirectories. In that situation, Claude Code discovered skills on its own by looking in nested directories named `.claude/skills`.